An observatory's scheduling assistant swung the telescope as soon as the night operator's approval showed up in the live feed. Later the developer found that the approval had only been waiting in line.

Events in Claude Managed Agents carry `processed_at`, which is set on processed events and empty on queued ones. A queued `user.tool_confirmation` (the allow-or-deny answer to a tool call) can still be dropped by the server, so it is not yet a decision. The Python reference custom tool loop (beta namespace, Python 3.11+, `anthropic` 2.19.0+) begins its event handler like this:

```python
if event.id in seen:
    return
if event.processed_at:
    seen.add(event.id)
elif event.type == "user.tool_confirmation":
    return
```

An ID enters the `seen` set only once `processed_at` is set, so the processed version of a queued event is not discarded as a duplicate. Unprocessed confirmations are ignored, while unprocessed events of every other type are handled straight away.